The string "Tool result text" can be passed to or from an LLM over the Model Context Protocol (MCP, schema version 2026-07-28) with very little wrapping. It goes into a `text` property, and a `type` property set to `"text"` sits beside it. Those two properties are the only required ones, so the JSON below is a complete, minimal instance of the MCP type `TextContent`.

```json
{"type": "text", "text": "Tool result text"}
```